Nadia administers a knowledge base for a product team. Every tool in her stack, from the similarity lookup to the question-answering step, accepts only plain text, so the team's launch presentations have stayed outside it.

A text narration brings them in. Through the Claude API, she sends each deck as a PDF `document` block and asks Claude to narrate it page by page, describing every visual element and number. The Claude Cookbook recipe "Working with charts, graphs, and slide decks" demonstrates this with `claude-sonnet-5-5` and the Anthropic Python SDK. Once the narration exists, the deck can be used in any text-only workflow, including vector search.

The recipe adds a caveat: its narration is pretty good but far from perfect. It runs a sanity check by asking questions of the narration alone, and Nadia can do the same with her decks before indexing them.